While evaluating a grants management product, Yuki, a tenant administrator at an arts council, receives setup notes from the vendor. They list a client ID and a client secret and say that sign-in fails without both. She wants to know whether Claude can work with the product before her office buys it.

In Claude for Government, a connector links Claude to a service's Model Context Protocol (MCP) server. It has two OAuth options in which each member signs in: **OAuth (members sign in)** and **OAuth (pre-registered app)**. Neither option stores a secret. If the server's sign-in provider requires a client secret, members can't connect to that server, and switching from one OAuth option to the other does not help. Yuki asks the vendor whether its sign-in provider can work without a client secret, either by letting apps register themselves or through a registered app's client ID.